**Q: Which Zoom OAuth scope for starring a channel?**

Use the classic scope `chat_event:write`. Its description, "Manage your chat event info", doesn't mention stars, but its single associated API is Star or unstar a channel or contact user. The same API therefore handles both channels and contact users, and both starring and unstarring. This mapping comes from the classic OAuth scopes reference in the Zoom plugin of Anthropic's knowledge-work-plugins repository. That reference lists the same API under `chat_event:write:admin`, which it describes as "Manage account's chat event info".